An IT administrator at a large manufacturer notices that employees are uploading instruction folders to Claude, some of them with scripts attached. She has been opening files by hand to look for anything harmful, and she cannot keep up with the volume.

Skill scanning is the feature that matches her concern. The uploaded folders are skills: collections of instructions, scripts, and resources that Claude loads for specialized tasks, and custom skills can have executable scripts attached. On the Enterprise plan, organizations can turn on skill scanning to check uploaded skills and plugins for malicious content.

Two details matter for her rollout. Skill scanning is an Enterprise plan option that the organization turns on, and it covers uploaded plugins as well as uploaded skills. Her company is on Enterprise, so turning on skill scanning is the step to take.